**Briefing: CargoAi in the Claude marketplace**

CargoAi is an air cargo plugin with a listing in the Claude marketplace at claude.com/marketplace/plugins/cargoai. Its tagline reads "Instant air cargo rates, quotes & tracking", and the page carries an "Add to Claude" link. The core offer has two parts: a user can browse air cargo rates, and a user can track air cargo, both directly from Claude.

**Who it is for.** The listing names forwarders, meaning freight forwarders, as the audience. It describes CargoAi as "an AI-powered freight agent that helps forwarders get instant quotes and monitor shipments faster, with less friction." The claims about speed and reduced friction are the listing's own. The same text invites users to make CargoAi a native part of their AI workflow and to bring their CargoMart operations into the conversation with Claude.

**What it provides.** Six tools appear on the CargoAi listing, in this order:

1. `track_shipment`
2. `search_rates`
3. `airline_contact`
4. `gha_information`
5. `subscribe_shipment`
6. `unsubscribe_shipment`

Three of the six names contain the word "shipment": `track_shipment`, `subscribe_shipment` and `unsubscribe_shipment`. One name, `search_rates`, refers to rates, which is the first item in the tagline. The remaining two are `airline_contact` and `gha_information`. The listing gives these tools by name only.